**We're privately held. What will Finance and Legal have to dig up for Enterprise Frontier Safeguards?**

From Finance, the application for Enterprise Frontier Safeguards (EFS, in beta) needs at least one publicly available figure and its source. Any of four will do: revenue, valuation, funding raised, or number of employees.

Legal supplies the legal name and addresses, the registration country, number and date, and the majority owner along with any record of ownership. Your own part is a government ID and a selfie, unless you've already verified your identity in the Verification Portal, Anthropic's site for applying to programs. Cloud admins, Product and Security also contribute answers, and public bodies and universities give somewhat different details. Since most of it comes from other teams, send your requests early.